`CLAUDE_CODE_EVEN_MORE_DANGEROUSLY_SKIP_PERMISSIONS` is absent from sessions that Claude Code starts for you. Background sessions, agent team teammates in split panes, and sessions a Remote Control server creates all start without it, so their critical-path `rm` and `rmdir` commands keep the usual prompt or denial. Start `claude` from your own shell to use the variable, which turns that prompt off in `bypassPermissions` mode on v2.1.311 or later. Set it only in an isolated environment whose contents you can afford to lose.